From a customer's seat, support comes down to whether the problem was fixed in the first interaction and whether the experience was a good one. A team with a Claude-based ticket router can measure both. Solving 70 to 75 percent of tickets at first contact is typical, with leaders at 80 percent or more. For happiness, often gauged by a survey after the interaction, the aim is 90 percent or above, and leaders often hit 95 percent or better. These measures are first-contact resolution rate and customer satisfaction (CSAT) scores.